Where do the seconds go in a multi-call job on the Claude API? Some are start-up delays, paid once per call. Some are spent delivering output, and depend on how many tokens there are and how fast they arrive. The rest pass outside the model, for example in tools or on the network. Adding the three gives an approximate wall-clock figure: calls × time to first token + output tokens ÷ output speed + everything else. This sum is the task-time equation.